**Worked example: asking Claude for as much output as fits**

A developer sends prompts of widely varying length to `claude-opus-5-6` and wants the longest possible answer each time. Counting input tokens to work out the room left in the model's context window is unnecessary. The `model_context_window_exceeded` stop reason reports when a response has filled that window, so the request can set a large `max_tokens` and inspect the outcome afterward.

```python
def get_max_possible_tokens(client, prompt):
    response = client.beta.messages.create(
        model="claude-opus-5-6",
        messages=[{"role": "user", "content": prompt}],
        max_tokens=20000,
    )

    count = response.usage.output_tokens
    match response.stop_reason:
        case "model_context_window_exceeded":
            print(f"Generated {count} tokens (context limit reached)")
        case "max_tokens":
            print(f"Generated {count} tokens (max_tokens reached)")
        case _:
            print(f"Generated {count} tokens (natural completion)")

    return next((block.text for block in response.content if block.type == "text"), "")
```

The call goes through `client.beta.messages.create` in the Anthropic Python SDK. The figure 20000 keeps it eligible to be non-streaming, since that SDK insists on streaming for values beyond about 21k.

The function distinguishes three outcomes:

- With `model_context_window_exceeded`, the response received the most tokens that the input size allowed.
- With `max_tokens`, it received exactly the number requested.
- Every remaining value falls to the default case, which this function labels a natural completion.

In all three, `response.usage.output_tokens` gives the number of tokens generated. The first two outcomes are both truncations, so the returned text is incomplete in those cases.